With Token counting, a developer on the Claude API learns how many tokens a request uses on one specific model by supplying that model's ID. Tokens are pieces of text, the units Claude models process. The model ID matters because the same text yields different counts under different tokenizers. The language of the text and the type of content change the count as well.